When an advisor returns to the link for an earlier portfolio report and finds it dead, the prescribed fix is a fresh run of the report, with no effort spent diagnosing the link. Claude is instructed to get the advisor's confirmation before that rerun, just as it would have before the original one. The rule applies to portfolio systems that produce reports but no structured holdings, and it is found in `partials/rules/report-only-systems.md` in the Claude for Financial Advisors plugin from Anthropic.